`tools/list`, `resources/list` and `prompts/list` are the list endpoints of the Model Context Protocol (MCP). Under SEP-2567, created on 2026-03-11, their results are session-independent: with sessions removed, no per-session or per-connection scope remains for them to depend on. This does not make the lists permanent. A server deployment or a change in auth can still alter what they return. How clients cache the results and invalidate them in those cases is specified in a separate proposal, SEP-2549.